Two teams at a research lab have reorganized, and Leila, who runs infrastructure there, must change which workspaces are attached to one workload identity federation rule in the lab's Claude API organization: add the new team's workspace, drop the old one, and confirm the result.

The Claude API has an endpoint for each step, all nested under the rule's ID:

```
POST   /v1/organizations/federation_rules/{federation_rule_id}/workspaces
DELETE /v1/organizations/federation_rules/{federation_rule_id}/workspaces/{workspace_id}
GET    /v1/organizations/federation_rules/{federation_rule_id}/workspaces
```

These are Add Federation Rule Workspace, Remove Federation Rule Workspace and List Federation Rule Workspaces, in that order. Adding and listing share a path, while removal also names the workspace through `{workspace_id}`.

Leila cannot do this with an Admin API key, which these endpoints don't accept. She needs an OAuth access token with the `org:admin` scope, available from `ant auth login --scope org:admin` or a workload identity federation rule.